The registration script for a fantasy-football advice bot loops over every Kubernetes node, looks up an identifier for each, and creates a near-duplicate identity entry per node. New nodes mean running it again.

The bot calls the Claude API through Workload Identity Federation, so it needs a SPIRE registration entry that maps its selectors to a SPIFFE ID. The loop exists because each entry's `parentID` is one node's auto-generated agent ID:

```text
spiffe://prod.example.com/spire/agent/k8s_psat/prod-cluster/NODE_UID
```

The `NODE_UID` part comes from this command:

```bash
kubectl get node <node-name> -o jsonpath='{.metadata.uid}'
```

That form names a single node. For cluster-wide registration, parent the entry to a SPIRE node alias instead, so that it matches workloads on every node. The SPIRE Kubernetes quickstart takes the same approach.